**The `env` entry in a Claude apps gateway policy**

An `env` entry in a `gateway.yaml` policy is how a Claude apps gateway delivers `CLAUDE_STREAM_IDLE_TIMEOUT_MS` to Claude Code. Add it to each policy that already delivers Claude Code settings to the developers you want to cover. Its place is under whichever key that policy already has: `code`, `cli`, or `settings`. In a policy keyed `cli`, the addition looks like this:

```yaml
cli:
  env:
    CLAUDE_STREAM_IDLE_TIMEOUT_MS: "1800000"
```